Leak response takes first place among the maintenance tasks for an MCP tunnel in Claude Enterprise. If one of the tunnel's credentials has leaked, respond to that leak before tracking expiry dates, checking certificate renewal, or doing anything else. Research preview tunnels in claude.ai get no exception: the leak is handled first on those as well.